**Q: Can I toggle to Customer use in the Verification Portal to see what happens, then toggle back?**

Don't experiment with it, because you can't reverse the change yourself. In Anthropic's Verification Portal, which asks about use before you accept the terms for Enterprise Frontier Safeguards (in beta on Claude Platform), **Customer use** means that people outside your business use your product or service. Switching to it ends any access that's only for internal use and can block some requests. Going back to **Internal use** requires contacting Anthropic support.

The question about protected health information (PHI) is just as sticky. After Anthropic records that an organization doesn't process PHI, you can't remove that record on your own; you have to contact support for that as well.